Anthropic's dcf-model skill, a discounted cash flow (DCF) modeling skill in the model-builder plugin of the financial-services GitHub repository, closes its cost of capital step with typical ranges for the weighted average cost of capital (WACC). Large-cap, stable companies typically fall at 7-9%. Growth companies typically sit at 9-12%. Companies classed as high growth or high risk typically reach 12-15%.